A developer who comes across sample code for tasks in the original Model Context Protocol (MCP) proposal is reading pseudocode, not a normative definition. The samples target the v1 SDKs and accompany a design that is now preserved for history. The document they belong to is SEP-1686, "Tasks", created on 2025-10-20, which does not reflect protocol changes made after it was finalized.